**I need to pull a list of users out of Zoom for a script. What request does the Zoom plugin show for that?**

Under the heading "List Users with Pagination", the `build-zoom-rest-api-app` skill in the Zoom plugin of Anthropic's knowledge-work-plugins repository shows a GET request to the Zoom REST API at `https://api.zoom.us/v2/users?page_size=300&status=active`. The query string sets `page_size` to 300 and `status` to `active`, and the only header in the example is `Authorization: Bearer ACCESS_TOKEN`, where `ACCESS_TOKEN` is a placeholder for your token.

```bash
curl "https://api.zoom.us/v2/users?page_size=300&status=active" \
  -H "Authorization: Bearer ACCESS_TOKEN"
```